**My code-reviewer subagent seems to have amnesia every time I call it. Why doesn't it remember the last review?**

In Claude Code, every subagent invocation creates a new instance. A subagent is a specialized assistant that works in its own context window, and calling it a second time does not continue the earlier run. To pick up where an existing subagent left off, ask Claude to resume it:

```text
Use the code-reviewer subagent to review the authentication module
[Agent completes]

Resume that subagent and have it analyze the authorization logic
```

The second prompt makes Claude continue the same reviewer, which still has the full context from its authentication review.